Two versions apiece from four families, plus one Haiku, add up to the broadest choice for retaining valid thinking after an API-written summary. The Fable and Mythos families contribute Claude versions 5.1 and 5.2, the Opus and Sonnet families contribute 5.5 and 5.6, and Claude Haiku 5.5 makes nine. That complete set is available for the compaction and preserved thinking beta in three places only: Claude Models on Google Cloud (Google managed), Microsoft Foundry (hosted on Anthropic), and the Claude API.